Before any read of account data is sent to a custodian, someone has to work out which accounts make up the household, since a custodian has no household record to look up. The prescribed order is a search first and a question second: client and account-owner records are searched using the names of the household's members, and the advisor is then asked which results belong. Anthropic assigns this job to Claude in `account-only-systems.md`, a rule file of the Claude for Financial Advisors plugin.